**Before I roll this out, I'd love to know what blocked colleagues will see. If one of them tags Claude in a busy channel, does everybody watch them get turned down?**

No, the notice is private. With **Restrict to roles with Claude Tag access** turned on (Enterprise plan), a member whose roles don't grant the **Claude Tag in Slack** capability can still type an @-mention or send Claude a DM, but Claude doesn't act on the request. That member sees a notice visible only to them. It says that their role doesn't allow Claude Tag and tells them to ask their admin for access. The handling is the same for an @-mention and for a DM.